**Decision guide: will this edit to a live Linked billing app start a review?**

Use this guide before editing a Linked billing app whose status in the Claude Console is **Active**. Such an app, part of the Claude Platform OAuth beta, lets any eligible customer link an organization and be charged for the requests you bill to it.

**Does Anthropic invoice your organization for its API usage?** If so, no change starts a review. Invoiced billing also exempts the app from review when it is first published. Otherwise, look at what you're changing.

| Edit | Starts a review? |
| --- | --- |
| Name | Yes |
| Logo | Yes |
| Homepage | Yes |
| Redirect URIs | Yes |
| Permissions | No |
| Client authentication | No |

**Can you accept a pause in new customers?** A reviewed edit restricts new connections to test users, the people on the app's **Test users** list, until Anthropic approves it. A rejection leaves the restriction in place. Even a logo swap carries this cost, so avoid one while you expect new customers to link.

**Is the change ready for customers to see?** Review doesn't hold the edit back. It takes effect once the Console saves it, and customers see it before Anthropic decides. In the meantime the status reads **In review**, and the result usually arrives by email to whoever saved the change.

**Did you start a logo change by mistake?** Uploading or removing a live app's logo on the **Appearance** tab opens a dialog box. The change goes ahead when you click **Send to review**, and canceling keeps the current logo.